A mobile developer named Tomás has spent the afternoon with Claude Code. Before committing, he wants to see what changed in this session, then everything uncommitted, then the whole branch. So far he has been switching to a second terminal to compare.

The diff panel that `/diff` opens in fullscreen rendering covers all three views. Claude Code's built-in `cc-plugin-diff` mod draws the panel and handles three keybinding actions. With the panel open, Ctrl+X B runs `app:cycleDiffBase`, which cycles the comparison base in this order: this session, uncommitted, then branch.

His change touches forty files, so the panel's file list overflows. Ctrl+Up or Meta+Up runs `app:diffFileListUp` to scroll the list up, and Ctrl+Down or Meta+Down runs `app:diffFileListDown` to scroll it down. These keys are defaults, and running `/keybindings` opens the file where he can change them.